**Labeling output when builds overlap**

Jobs 7 and 8 are both building, and one of them finishes. Starting its output with "Job 7" can help Claude tell which of the two calls it answers, so restate the ID whenever more than one call is in progress. The output itself shouldn't go in the initial "still running" reply that made the call async. It travels afterward, in a `tool_result` that Claude API async tools call a late result. The feature needs a model that supports async tools.